Whether an empty summary fails loudly or quietly depends on a header. Take a create request that opens a fresh Claude API message thread from a `compaction` block in which threshold compaction (beta) left `content` as `null`. By default the request goes through, the block is disregarded, and the thread starts with no trace of the earlier exchange. The same request is rejected with a 400 error when it carries the beta header `compact-2026-09-04`.